**When the Claude apps gateway needs more connections than Postgres has left**

If replicas multiplied by pool size exceeds what the PostgreSQL database can spare, an operator of the Claude apps gateway changes one of three things. The database can get a higher `max_connections`. The deployment can run fewer replicas, or start fewer extra ones during rolling updates. The pool can shrink through `store.max_connections`, although with spend limits on it must stay large enough for each replica's load. Otherwise spend checks can time out waiting for a connection, and this appears in the gateway log:

```text
spend check failed: spend precheck timed out
```